**Closing off a halted turn without pausing again**

You have unpaused an agent on a self-hosted Claude Managed Agents server and want one session's turn to stay dead, but a second pause is unattractive. Copying the session's files and then archiving it achieves this, at the cost of a step that can't be undone and may take `/workspace` with it. The measure is needed for a session at its budget, because the turn can carry on once that budget is raised or removed.